Most of the drop in cost for a 45-request Claude Haiku 5.5 conversation came before the lowest setting was reached. Anthropic's October 21, 2026 sessions on the Messages API cost $0.082 USD when history was summarized at 90,000 tokens and $0.075 USD at 50,000, a small step. Summarizing at the 150,000-token default cost $0.272 USD, and never summarizing cost $0.729 USD. Three sessions per setting agreed to within 4%, with filler text and one-word replies. The setting being varied was the compaction trigger.